A developer building a spreadsheet-analysis assistant is turning his manual Kubernetes install into a repeatable script. His draft creates two bare namespaces and moves on, because he assumed that nothing more was involved.

A self-hosted Claude Managed Agents install also labels both namespaces. `cma-server` holds the servers, and `cma` holds the dispatcher and the sandbox pods in which the agent's tools run. Each receives the same pair of pod security labels, which set `enforce` to `restricted` and `enforce-version` to `latest`:

```bash
kubectl create namespace cma-server
kubectl label namespace cma-server pod-security.kubernetes.io/enforce=restricted pod-security.kubernetes.io/enforce-version=latest

kubectl create namespace cma
kubectl label namespace cma pod-security.kubernetes.io/enforce=restricted pod-security.kubernetes.io/enforce-version=latest
```

He places these lines early in the script, ahead of the Secrets, the dispatcher's certificate and both `helm install` commands. Running the install takes cluster-admin rights or the equivalent.